A technology journalist is writing about how AI teaching materials age. She wants to state accurately which model an old Anthropic prompting course was built around.

Anthropic's Prompt Engineering Interactive Tutorial was written to use Claude 3 Haiku. Its README described Claude 3 Haiku as "our smallest, fastest, and cheapest model." It also named two other models, Claude 3 Sonnet and Claude 3 Opus, and called both more intelligent than Haiku, with Opus the most intelligent.

She should report those comparisons in the past tense and attribute them to the README, because they describe the lineup when the course was written. A notice at the top of `anthropics/prompt-eng-interactive-tutorial` says the tutorial was written for models that have been retired, is no longer maintained, and will be archived on or after December 21, 2026.